**Is any advisor accepted everywhere?**

*Need a default advisor that never fails the pairing check. Exists?*

Two do. In the Claude API advisor tool (beta), `claude-mythos-5-2` and `claude-fable-5-2` are the only models that every supported executor (the request's `model`) accepts as the advisor (the tool's `model`).

They are also the sole options when the executor is `claude-fable-5-2` or `claude-mythos-5-2`. Those two executors return a 400 for any other advisor, even `claude-fable-5-1` or `claude-mythos-5-1`.

```json
{
  "type": "advisor_20260301",
  "name": "advisor",
  "model": "claude-fable-5-2"
}
```

Both Claude Fable 5.2 and Claude Mythos 5.2 return their advice as an encrypted `advisor_redacted_result`, which you can replay but not read.